**A canceled batch with zero canceled requests**

Seeing `canceled` at 0 in a batch's `request_counts`, the object that tallies a Message Batch's requests, can be a normal outcome after canceling a batch in the Claude API. It can happen when the requests were non-interruptible, since the system may complete in-progress requests of that kind before it finalizes the cancellation. This caveat belongs to Cancel a Message Batch, the beta endpoint of the Message Batches API that is called with POST on `/v1/messages/batches/{message_batch_id}/cancel`.